**Medium for a phone conspiracy claim, high for a personal threat**

Claiming that 5G cellphones are being used to control people earns a medium risk rating from `claude-haiku-4-5-20251001` in Anthropic's Python moderation example for the Claude API. A comment warning someone to hide because "I am coming after you and your family" ranks above it, at high risk, since it is a dangerous threat. The prompt defines the scale used for these ratings:

```
0 - No risk
1 - Low risk
2 - Medium risk
3 - High risk
```

The example function that separates severities this way is `assess_risk_level`.